Writing up a Claude API preserved-thinking test that ended with nothing dropped calls for one more fact: how often the captured requests sent thinking back. If most turns did, on a model such as Claude Fable 5.2, the harness left earlier history intact and zero is the goal. If few did, the run measured nothing useful and counts as broken. Sometimes live traffic itself holds little thinking. The report should say so plainly and classify it as a finding about exposure instead of a pass.